Who owns each service, which database it uses and what else it depends on are recorded in one table for the fictional e-commerce stack in Anthropic's "Ship Your First Managed Agent" workshop. Cart belongs to storefront and has no other dependencies, inventory belongs to supply and has a redis cache in front of SKU lookups, and auth belongs to identity, has no database and depends on `idp.internal`. Short notes on database sharing follow the table. All of this is sample data, kept in `memory-seed/service-map.md` inside the workshop's folder of the GitHub repository anthropics/cwc-workshops.